**Q: I already wrote a description when I created my memory store. Why is there also an `instructions` field when I attach it? Seems redundant.**

They cover different things in Claude Managed Agents, where memory stores were in public beta as of April 2026. The store's `description` says what the store is for. The `instructions` field of a `memory_store` resource is per-attachment guidance: it tells Claude how to use that particular store in that particular session. A typical use is asking Claude to check the store first and keep it current, as in this Python dictionary for the session's `resources` array:

```python
memory_resource = {
    "type": "memory_store",
    "memory_store_id": store.id,
    "access": "read_write",
    "instructions": (
        "This customer's personal preferences: sizes, style, budget, and "
        "materials to avoid. Check it at the start of every conversation "
        "and update it whenever you learn something new."
    ),
}
```